Issuers don't all map to customers in the same way. With Claude Managed Agents, one issuer URL corresponds to one customer. Elsewhere, a single issuer may cover many customers. An authorization server that verifies workload authorization grants (beta, by request) must always match `iss` exactly to a stored customer issuer, and it can consider adding a second condition for the claim that shared issuers use to separate customers: `tenant`.